Kwame is designing an admin screen for a property management app. It shows the separate strands inside one agent conversation, and his mockup has buttons labelled New, Edit, Delete and Archive for each strand.

Beta Managed Agents in the Anthropic TypeScript SDK exposes a session's threads under `client.beta.sessions.threads`, which has three methods:

```ts
client.beta.sessions.threads.list(sessionID, { ...params });
// GET /v1/sessions/{session_id}/threads
client.beta.sessions.threads.retrieve(threadID, { ...params });
// GET /v1/sessions/{session_id}/threads/{thread_id}
client.beta.sessions.threads.archive(threadID, { ...params });
// POST /v1/sessions/{session_id}/threads/{thread_id}/archive
```

`list` takes the session's ID and returns `BetaManagedAgentsSessionThreadsPageCursor`. `retrieve` and `archive` take the thread's ID, and both return `BetaManagedAgentsSessionThread`. The threads group includes no create, update or delete method, so only the Archive button in Kwame's mockup has a matching call. He keeps that button, adds a list view and a detail view, and removes New, Edit and Delete.